# How to Change a Region's Bucket in the Beta Google-Managed Data Controls API

These steps concern the `storage` control, the customer-owned storage setting of a user profile for Claude on Google Cloud's Agent Platform, in the beta Claude API.

**1. Know how a bucket is named.** The API's `BetaGoogleManagedBucketReference` object identifies a Cloud Storage bucket by the project that holds it and by its own name. Both fields are strings. `bucket_name` is the Cloud Storage name, and `project_number` is the Google Cloud project's number written in decimal. With placeholder values, a reference looks like this:

```json
{
  "bucket_name": "example-bucket",
  "project_number": "123456789012"
}
```

**2. Pick the parameter form.** The control is set with `BetaGoogleManagedStorageControlParams`, which is either `BetaGoogleManagedStorageEnabledParams` or `BetaGoogleManagedStorageDisabledParams`, told apart by `type`. The control itself, `BetaGoogleManagedStorageControl`, mirrors this with `BetaGoogleManagedStorageEnabled` and `BetaGoogleManagedStorageDisabled`.

**3. Send the update.**

```
POST /v1/user_profiles/{user_profile_id}/providers/google/data_controls
```

This endpoint, "Update Google-Managed Data Controls", changes the bucket or key set for a region and also switches controls on or off. You can leave out the regions and controls that you do not want to touch, because they stay as they are.

**4. Recognize the related objects.** `BetaGoogleManagedStorageBucket` represents the bucket configured for a region. `BetaGoogleManagedStorageFailedCheck` describes a single check that a verification attempt failed.

**5. Leave any retired bucket alone until it expires.** A bucket that a region has retired is represented by `BetaGoogleManagedRetiredBucket`. Until its `expires_at` time, keep the bucket and Anthropic's access to it as they were when it passed verification.